# Design note: consolidating two Haiku services on Amazon Bedrock

## Context

A ticket router runs Claude Haiku 5.5 and a document tagger runs Claude Haiku 4.5, both on Amazon Bedrock. The proposal moves both to Claude Sonnet 5.6.

## Endpoint

The Bedrock ID for Claude Sonnet 5.6, `global.anthropic.claude-sonnet-5-6`, belongs to `bedrock-runtime`, the endpoint behind the `InvokeModel` and `Converse` APIs. The tagger calls `bedrock-mantle` today. Should that endpoint's supported models omit Claude Sonnet 5.6, the tagger switches to `bedrock-runtime`. It counts tokens before each call, so support for token counting gets checked ahead of the switch.

## Routing

With the `global` prefix, AWS may route requests worldwide. The router currently uses a single-geography prefix. Staying in that geography requires the same kind of prefix, and Claude Sonnet 5.6 might not take it, so the accepted prefixes are reviewed first.

## Request changes

The router (from Claude Haiku 5.5) disables thinking, forces a tool call and rewrites earlier turns. Claude Sonnet 5.6 can't run with thinking disabled, and it returns errors for forced tool use and for edits to earlier turns. All three behaviors go.

The tagger (from Claude Haiku 4.5) never requests thinking but will have it on anyway, because Claude Sonnet 5.6 keeps it always on. Its `temperature` setting and prefilled assistant turn must be removed, since sampling parameters and prefill return errors, as do thinking budgets and forced tool use.

## Cost

Both services pay more per token. For the tagger, text that measured 10,000 tokens on Claude Haiku 4.5 comes to about 13,000, roughly 30 percent more.